**Omitting `budget` on `sessions.create`**

The `budget` field on `sessions.create` is optional in Claude Managed Agents (beta header `managed-agents-2026-04-01`), and leaving it out produces a session with no spend cap at all. Creation is the only time a budget can be attached. A session that starts without one can never gain one afterward, so the choice between capped and uncapped has to be made before the session exists.